Picture a chatbot that sends only the user's newest question on its third call to the Claude Messages API. By default, that request includes nothing from the first two turns, because the API doesn't carry a conversation over from one request to the next. The application is expected to send the complete history in `messages` on each call. The term for this default behavior is stateless.